**C# versus Ruby when the last fallback entry fails**

`BetaRefusalFallbackHandler`, the C# Claude SDK's beta refusal fallback middleware, moves to the next entry when a non-streaming retry errors and raises the error of the last entry. After a 400, it first resends once without the credit token, provided the retry had a token and the entry set fields besides `model`. Ruby's `Anthropic::BetaRefusalFallbackMiddleware` also advances through the list, yet a failure on the last entry gives you the refusal.